A site reliability engineer named Farah is setting up a recurring log summary on her workstation. She wants to decide which model handles it and how approvals work during runs, but she has searched the schedule controls and found neither choice.

For a scheduled task in Claude Code Desktop, both choices are in the toolbar of the instructions box, which is the box below the task's name where she writes what Claude should do. There she selects a permission mode and a model before clicking **Create**.

If Farah leaves the permission mode unchanged, runs use her Claude Code settings. Permission prompts are configurable per task for Desktop scheduled tasks, so she can pick a mode for the log summary when she wants it to differ from her usual settings.